**Q: I sent `@Claude connect` in our Slack Enterprise Grid and got two codes back. Which one do I use for Claude Tag?**

That depends on how much you want to link to your Claude organization. When a Slack Org Owner or Org Admin sends `@Claude connect`, with no other text, in a channel of any workspace in the Grid, Claude replies with two pairing codes:

- The code beginning `enterprise_` pairs every workspace in the Grid that isn't already paired on its own.
- The code beginning `workspace_` pairs only the workspace where the command was sent.

Use `enterprise_` for the whole Grid. It is also the only pairing that covers one-to-one direct messages from every workspace in the Grid.